**Limiting where web fetch gets its URLs**

A developer using the Claude API's beta web fetch tool can decide which sources feed the set of URLs it is permitted to fetch. User input is an all-or-nothing choice, set through `user_input` as `all` or `none`. Tool results get finer control through two filters, each with four variants: `all`, `none`, `only` (results of the named tools alone) and `except` (all results other than the named tools'). Naming a tool requires that the same request declare it in `tools[]`. The object that holds these settings is `BetaWebFetchURLSources`.